A newly triaged AI use case may hit a regulatory trigger, which raises the question of whether the team already meets the rule involved. Anthropic's ai-governance-legal plugin, in the claude-for-legal repository, handles this by linking use case triage to a gap analysis aimed at the specific requirement for that type of use case. The skill that performs this comparison of requirement against current practice is called reg-gap-analysis.